**Reaching the newest models through Vertex AI**

Lukas runs his company's third-party (3P) deployment of Claude Desktop on Vertex AI. He is moving staff to the newest models and needs to know which endpoint to choose and whether the desktop app can use it.

Claude Desktop v1.21459.0 (2026-07-14) added support in 3P deployments for two multi-region Vertex AI endpoints, `eu` and `us`. The release described these endpoints as required for the newest models with EU and US data residency. The pairing follows the names: `eu` goes with EU data residency and `us` goes with US data residency. Because support for both arrived in v1.21459.0, Lukas should confirm that his users' computers have received that update before he moves the deployment to the `eu` or `us` endpoint.